# Choosing between PostToolUse, PostToolUseFailure and FileChanged in Claude Code

Claude Code hooks are handlers that run automatically on lifecycle events, and a hook's `matcher` filters which occurrences of the event trigger it. Several events can react to work that has already happened, and the right one depends on what should set the hook off.

**A particular tool succeeded.** Use `PostToolUse`, which runs immediately after a tool completes successfully. Its matcher compares against the tool name and accepts the same values as the matcher for `PreToolUse`, the event that runs before a tool call. A matcher of `Edit|Write`, for instance, covers those two tools.

**Any tool succeeded.** Keep `PostToolUse`, and either leave `matcher` out or set it to `"*"`. The hook can then work out what changed, for example with this command:

```bash
git status --porcelain
```

**A tool ran, and it may have failed.** Register the same hook a second time under `PostToolUseFailure` so that failed calls are covered as well.

**A specific file changed on disk, by any means.** Use `FileChanged`. A `PostToolUse` hook that matches `Edit|Write` is tied to those tools, so Claude Code doesn't run it when a `Bash` command or a process outside Claude Code rewrites the same file.

**The hook is deployed through managed settings.** The success-only rule has an exception here. In the main conversation, `PostToolUse` hooks that come from managed settings also run after some failed calls. Such a hook should handle both a successful result and a failure.